**Continuing to speak after dictation cuts off**

Suppose a Claude Code recording hits its 10-minute limit in the middle of a thought, leaving the transcript unsent in the prompt. As long as those words are untouched, the user can move the cursor to their end, tap `Space`, and keep talking. Tapping once more submits the earlier and newer text together if the addition came to three words or more. Editing the words first removes this option, which is called resuming a tap-mode recording.